**`type: azure_key_vault`**

`azure_key_vault` is the `secret_store` type that points a self-hosted Claude Managed Agents server at Azure Key Vault. The server then writes the secret of each new vault credential to the key vault, and its database keeps only a reference. `vault_url` gives the URL of the key vault, and `prefix` gives the name prefix reserved for the server's secrets.

```yaml
secret_store:
  type: azure_key_vault
  vault_url: https://my-vault.vault.azure.net
  prefix: cma-server-prod--
```